**Q: Slack says Claude Tag has been turned off for our org. Who turns it on, and where?**

An Owner of the Claude organization does it. The Owner opens `claude.ai/admin-settings/claude-tag` and turns on the **Enable Claude Tag in Slack** switch. To confirm, mention `@Claude` in Slack again: if the switch was the problem, the mention now gets a normal reply instead of "Claude Tag has been turned off for your Claude organization". Make the change in the organization that the reply's parenthetical points to. If the message persists, or the switch can't be turned on at all, the next thing to check is which Claude organization the Slack workspace is paired to.